**Rebuilding a crashed database from the feed**

A pottery-supply shop's reporting database is lost in a disk failure. The developer plans to reload it from Claude's record of organization activity, but remembers that recording was off for three weeks in spring and fears everything before that was wiped.

The record is the Compliance API's Activity Feed, read with a key that holds `read:compliance_activities`:

```
GET /v1/compliance/activities
```

Turning off the Compliance API doesn't delete Activity Feed events recorded earlier, so the spring pause did not remove the winter history. The three weeks themselves are a different matter: activity during the off period isn't recorded and can't be recovered. Recording picked up again only when the Compliance API was switched back on.

The rebuilt database will therefore show events before the pause, an empty stretch, and events from the re-enable moment onward.